Older tool versions need attention in a migration from Claude Sonnet 4 to Claude Sonnet 5.6. For code execution, if the application uses it, upgrade to `code_execution_20260521`. For the text editor tool, strip out handling of the `undo_edit` command and set the tool's name to `str_replace_based_edit_tool`. Claude Sonnet 5.6 accepts exactly one text editor version, and that version is `text_editor_20250728`.